# How to Plan the Rounds of a Cost-Cutting Hill-Climb

These steps apply when you run `/claude-api hillclimb` on a Claude-powered app. A hill-climb changes the app, re-runs a fixed eval, and repeats, so the rounds need a plan before the first one starts.

**1. Decide what role cost plays.** A budget that caps the loop's own spending is different from a goal of making the app cheaper. The cost-specific procedure in the next step is for the second case.

**2. If cheaper is the goal, follow the cost lever order.** Begin by checking caching health, then audit the prompt. Next comes a staircase walk across model × effort combinations. With the model frozen, climb the prompt. After that, do a down-left re-probe, and finish with a registered joint confirm. This variant narrows the general loop with pre-registered adoption gates and its own cost-specific stopping rules.

**3. Choose how often to hear back.** Three cadences are offered, and the loop runs by itself between check-ins:

- *Until plateau*, the recommended choice, reports once gains flatten or a guardrail metric (one that must hold steady, such as accuracy) regresses outside noise.
- *One round at a time* proposes a change, runs it, reports and asks again, which suits someone who wants to direct every edit.
- *N rounds* runs a number you type, reports, and asks whether to go on.

The same answer doubles as the stopping condition, so no separate check-in question is needed.

**4. Ground any plateau threshold in measurement.** Delta, the per-round gain below which a round counts as flat, has to exceed the eval's noise floor.